**A note to a new teammate about reading Claude Messages API responses (Python SDK)**

Welcome to the team. Before you touch our integration code, get used to looking at `stop_reason` every time you handle a Claude Messages API response. The field arrives in the body of a successful response, alongside the message, and it says why generation stopped normally. Its presence doesn't mean that something broke. It also doesn't always mean that you have a finished answer: `max_tokens` means that the output hit the limit we set, `tool_use` means that Claude is calling a tool, `pause_turn` means that a server-side tool loop ran out of iterations, and `refusal` means that Claude declined. Each of those needs its own code path.

Our entry point is a single `match` statement:

```python
def handle_response(response):
    match response.stop_reason:
        case "tool_use":
            return handle_tool_use(response)
        case "max_tokens":
            return handle_truncation(response)
        case "model_context_window_exceeded":
            return handle_context_limit(response)
        case "pause_turn":
            return handle_pause(response)
        case "refusal":
            return handle_refusal(response)
        case _:
            return next(
                (block.text for block in response.content if block.type == "text"),
                "",
            )
```

Pay attention to the last branch. It is meant for `end_turn`, the value for a naturally completed response, but it accepts every value that isn't listed above it and returns the first text block as if the answer were complete.

That matters on the day you pick up a ticket involving structured outputs or strict tool use, the features where the output is supposed to match a schema that we supply. In rare cases it might not match. On models later than Claude 5.5, the stop reason `schema_enforcement_failed` can report this, and the function above would let it fall through to `case _:`. Give it a case of its own as part of that ticket, and have that case discard the response without running its tool calls.